**I've been looking for where to paste an Anthropic API key in the curl call that creates an agent on Bedrock. Where does it go?**

The curl example for Create Agent in Managed Agents on Amazon Bedrock (beta) has no Anthropic API key in it. It authenticates with AWS SigV4 request signing, using your AWS credentials:

```bash
--aws-sigv4 "aws:amz:$AWS_REGION:bedrock" \
--user "$AWS_ACCESS_KEY_ID:$AWS_SECRET_ACCESS_KEY" \
-H "x-amz-security-token: $AWS_SESSION_TOKEN"
```

The `--aws-sigv4` value ends with your Region and `bedrock`, `--user` joins the access key ID and the secret access key with a colon, and the session token travels in the `x-amz-security-token` header. Add these options to the POST to `https://bedrock.$AWS_REGION.amazonaws.com/anthropic/v1/agents`. Only a caller that signs in as an IAM role can create an agent.